Claude Docs, Claude Slides and Claude Design are kinds of artifacts available on every Claude plan, Free included. They cover documents, slide decks and designs. An artifact is work Claude builds in a panel beside the conversation, with its own page and link. On any plan you can ask Claude for an artifact and have it make one of these three kinds, for example by saying "make this a Claude Slides deck."